**Q: Scopes for pulling Zoom survey data?**

Four endpoints cover it, and all four are read-only. The Zoom plugin in Anthropic's `knowledge-work-plugins` repository lists them under Zoom Account Survey Management in its granular OAuth scopes reference, each with only an `:admin` and a `:master` scope. No unsuffixed version is listed.

| Endpoint | Scopes |
|---|---|
| Get surveys | `survey_management:read:list_surveys:admin`, `survey_management:read:list_surveys:master` |
| Get survey info | `survey_management:read:survey:admin`, `survey_management:read:survey:master` |
| Get survey instances | `survey_management:read:list_survey_instances:admin`, `survey_management:read:list_survey_instances:master` |
| Get survey answers | `survey_management:read:list_survey_answers:admin`, `survey_management:read:list_survey_answers:master` |

The Survey Management table contains no `write`, `update` or `delete` scopes; every entry in it begins with `survey_management:read`.